SEP-3392 (Final, created 2026-09-25) answers a question that an earlier Model Context Protocol (MCP) proposal left open. SEP-2596 had named "feature maturity tiers" as unresolved and had pointed to the alpha/beta/GA model in Kubernetes. SEP-3392 gives the answer for extensions specifically, with a lifecycle of Experimental, Beta and Stable stages and the option of promotion into the core specification.